**Q: I've been treating `reg-change-monitor` as the thing that watches our policy documents for edits. Is that its job?**

Not quite. In the regulatory-legal plugin of Anthropic's claude-for-legal repository, the `reg-change-monitor` agent watches the regulatory feeds. Your policy library is what it matches those changes against. When a regulatory change matches something in that library, the agent flags the change for a gap-check. The materiality threshold captured in the cold-start interview also feeds this agent, as the filter that decides whether a development shows up immediately, in the weekly digest, or not at all.